Analytics API keys for the Claude Enterprise Analytics API are created in claude.ai by the organization's primary owner, in this order:

1. Open **API** under **Organization settings** (https://claude.ai/admin-settings/api-access).
2. Turn on the **Analytics API** toggle.
3. In the **Keys** section, click **Create key**.
4. Name the key, select the `read:analytics` scope, and click **Create**.
5. Copy the secret that is displayed and store it in a secrets manager.